A span is OpenTelemetry's record of one traced operation, and the Anthropic TypeScript SDK (`@anthropic-ai/sdk`) creates one for every request it sends. This depends on a step that the application takes: it has to register an OpenTelemetry tracer provider. After that registration, each SDK request comes with its own span. Anthropic's guide "Set up OpenTelemetry with the Anthropic SDK" explains how to deliver those spans to an observability platform.